**A sign-in fails before anything can be typed**

Arjun, a bioinformatician, protects his SSH key with a passphrase and reaches the compute cluster with a `ProxyCommand` in his SSH configuration. On his Windows PC, Claude Desktop never asks for the passphrase and shows the card "Ask your IT team about your organization's SSH program".

His device uses a non-Microsoft OpenSSH client, such as that of Git for Windows, named in `sshClientPath`. With such a client, Claude Desktop prompts only on a direct connection with a working `ssh-keygen.exe` beside the client, and a `ProxyCommand` makes the connection indirect. When Claude Desktop can't ask, only an SSH key that needs nothing typed signs in, and a sign-in that needs a prompt fails with that card. Arjun sends IT the `ssh.log` file from Claude Desktop's logs directory, which names the cause.